Destroying or replacing a Claude Managed Agents agent on Amazon Bedrock archives it, and by default the Anthropic Terraform provider will do neither. Removal therefore takes two steps. First, turn the safeguard off and apply that change; after that, destroy or replace the agent. The safeguard is the `deletion_protection` argument of the `anthropic_beta_bedrock_agent` resource, which is `true` unless the configuration says otherwise:

```terraform
deletion_protection = false
```